**My dice MCP App passes all the `curl` checks locally. What do I have to do to see it appear in a real Claude chat?**

Put the server where Claude can reach it, then connect it:

1. Give the MCP server a public HTTPS URL, or expose it through a tunnel while you're iterating. A `localhost` address doesn't work for servers added by URL.
2. Add it by URL as a custom connector.
3. Turn the connector on in a chat, using a host that supports MCP Apps, such as the Claude desktop app.
4. Ask Claude to use the tool, for example to roll dice.

Before you host the quickstart server for other people, add authentication. As written, it allows anyone who can reach it to call its tools.